Three routes end the lasting link between an app and a user who signed in with Claude (beta): a request from the app to the revocation endpoint, an action by the developer in the Claude Console, and an action by the user on claude.ai. Whichever route is taken, the old sign-in connection does not come back. A user who returns must sign in and approve offline access again, and Anthropic then makes a new connection. This permanent action is called unlinking.